**`limit` on List Memory Versions**

The `limit` query parameter of List Memory Versions, the beta Claude API endpoint for a memory store's version history, caps how many versions come back on a page. It accepts values from 1 to 100 and defaults to 20. One exception applies: with `view=full`, which includes each version's `content`, a page holds at most 20 versions.

```bash
curl "https://api.anthropic.com/v1/memory_stores/$MEMORY_STORE_ID/memory_versions?limit=100" \
    -H 'anthropic-version: 2026-10-21' \
    -H 'anthropic-beta: agent-memory-2026-07-22' \
    -H "Authorization: Bearer $ANTHROPIC_API_KEY"
```